**`end_turn` means done, doesn't it?**

*Years of tool loops taught me to break on `stop_reason` `end_turn`. Anthropic's example Python loop for async tools on the Messages API seems to do something else. What exactly?*

It checks for running calls first. An async call is one that your application answered with `status: "running"` and still owes a later result.

With no call running, `end_turn` ends the loop as you'd expect. With a call running, the loop waits up to 30 minutes for one of the running calls to finish, then sends the late results in a new `user` message and carries on. It ends at that point only if none finishes within the 30 minutes. Breaking immediately would mean that the call's result is never sent.